A DeFi protocol's bookkeeper asks for the old price of a wrapped token, and nothing comes back. In TRES Finance, pricing queries return `prices: {}`, an empty object, when no data is available, which is common for obscure, delisted or DeFi-wrapped tokens.

The tres-cost-basis skill of the TRES Finance plugin for Claude Code tells Claude not to give up after the default returns empty. It sets the request's `apiSource` field to `COINMARKETCAP`, `CRYPTO_COMPARE`, `REGULAR_FLOW`, `COINBASE`, `BINANCE` and `KRAKEN`, in that order:

```json
{
  "requests": [
    { "assetClass": "4272", "currencies": ["USD"], "timestamp": "2020-11-24T09:01:26Z", "apiSource": "COINMARKETCAP" }
  ]
}
```

If every one of them comes back empty, Claude informs the bookkeeper and asks for a manual price. Where it knows the token, it suggests an approximate value, for example about $1.00 for BUSD-pegged tokens.